# Troubleshooting: questions about a very long document fail or get weak answers

**Setup.** The application extracts all the text from a massive document, such as an 800-page financial report, and sends it to Claude in a single prompt:

```
Answer the user's question about the financial document.

<financial_document>
[entire text of the report]
</financial_document>
```

This whole-document approach is the most straightforward way to let Claude answer questions about a file, but it has serious limitations as documents grow.

**Symptom: the document does not fit.** Token limits on a prompt are hard limits. A very long document exceeds them and cannot be included in full.

**Symptom: the document fits, but the answers are weaker than expected.** Fitting within the limit does not remove every problem. Claude becomes less effective with extremely long prompts, and performance degrades when there is too much information to sift through. The answer can be present in the report while surrounded by hundreds of pages that have nothing to do with the question.

**Cause.** Both symptoms come from one underlying challenge, which is getting the right information to Claude without running into limits or hurting performance.

**Fix.** Retrieval Augmented Generation (RAG) targets that challenge. The report is preprocessed into manageable pieces called chunks, and each question is sent to Claude together with only the chunks that matter for answering it. The `financial_document` tags then hold a few relevant sections in place of the full report.